**Q: What's the difference between "training data cutoff" and "reliable knowledge cutoff" for Claude Mythos 5.2, and which current models go later?**

For Claude Mythos 5.2 the two dates coincide: both are June 2026. The reliable knowledge cutoff is the date through which a model's knowledge is most extensive and reliable.

Across the lineup, the reliable knowledge cutoffs form two groups. Claude Mythos 5.2, Claude Fable 5.2 and Claude Haiku 5.5 sit at June 2026. Claude Opus 5.6 and Claude Sonnet 5.6 reach October 2026, four months later. If your questions concern something from August or September 2026, that period falls within the cutoff of Opus 5.6 and Sonnet 5.6 but after the cutoff of Mythos 5.2.